Mei, a freelance app developer, has installed the Zoom plugin for Claude and scans its slash workflows, such as `/start` and `/build-zoom-meeting-app`. She is looking for the iPhone meeting guidance and wonders how it is set up.

That guidance is the `zoom-meeting-sdk-ios` skill, and its frontmatter marks it `user-invocable: false`, meaning it is not flagged for direct invocation by the user. The same frontmatter lists trigger phrases:

```yaml
user-invocable: false
triggers:
  - "meeting sdk ios"
  - "zoom ios sdk"
  - "mobilertc ios"
  - "ios default ui"
  - "ios custom ui"
  - "join meeting ios"
  - "start meeting ios"
```

These phrases cover the SDK itself, the choice between default and custom UI, and joining or starting a meeting on iOS. Mei's wish to join a meeting from her app corresponds to "join meeting ios".